A nightly job that tags customer reviews for a furniture shop ran well until someone replaced its credential. The code is unchanged, yet every call to the Claude API now fails with status 400 and an error object like this:

```json
{
  "type": "invalid_request_error",
  "message": "This API key is not scoped to a workspace, so this request must include the anthropic-workspace-id header with the ID of the workspace to use. Add the header, or use an API key that is scoped to a workspace."
}
```

The new Developer API key is scoped to the organization. Such a key works in several workspaces, and the job's requests never say which one to use. There are two fixes. The developer can send `anthropic-workspace-id` with the workspace's ID on each Claude API request, or give the job a key that is scoped to a single workspace, which lets requests omit the header.